A review of an existing shopping or merchant agent against anthropics/commerce-agents can involve an agent that is missing a flow altogether. Adding it is not part of converting rows in `/review-commerce-agent`, the review command of the commerce-builder Claude Code plugin. That command hands the missing flow to a separate command in the same plugin, typed as `/add-commerce-flow <flow>`, which adds one flow to an agent that already exists.